**I've got a project with several steps, and I never know which add-on fits which part. Someone told me the KitScout plugin picks tools step by step. Did I hear that right?**

You did, going by KitScout's listing on the Claude Marketplace. The listing says that the plugin finds the right MCP server, skill or plugin for each step of a project, and that it verifies what it finds. A second job concerns tools that are already installed: KitScout checks the agent tools a user already has, and it does so when the user asks. So the listing covers both choosing tools for new steps and reviewing an existing set on request.